Samuel maintains a wiki checklist asking each engineer at a dental-software firm to log in with the work account, avoid gateways, and clear old sessions. He would rather enforce it, and he'd like to begin before the Primary Owner applies the HIPAA configuration. That is the Claude Enterprise setting for organizations that handle protected health information under a Business Associate Agreement with Anthropic.

Claude Code managed settings, which an organization deploys for its developers, cover all three items. They can direct developers to sign in with a Claude Enterprise account (`forceLoginMethod`, `forceLoginOrgUUID`), block cloud providers and gateways (`allowedProviders`), and set how many days every computer keeps local session data (`cleanupPeriodDays`).

They apply whether or not the HIPAA configuration is in effect, so Samuel can start early. He should ask developers to back up local work before deploying. Settings deployed to computers don't reach cloud sessions.